A host that connects while a tool call is already under way may still need to show what that call is doing. For Bash, PowerShell, Agent and Monitor calls, the Claude Agent SDK for TypeScript has supplied that information since release 0.3.333. The host reads it from the `tool_progress` heartbeat message, in the field named `description`.